**Between-call notes found inside thinking blocks**

While preparing to remove an agent's commentary between tool calls, a developer inspects a Claude API response and finds those notes in thinking blocks. That placement is expected on Claude models that write progress updates. Not every model is in this group; the Thinking documentation names the ones that are. Because the form of the notes depends on the model, the first step before instructing the agent to stop writing them is to check whether the target model is listed and how it behaves.